A desktop support manager hears that a colleague wants to turn a small timer tool made in Claude into something that runs on his computer and pops up reminders. She needs to know what the company's current setup permits.

Three flags in the Compliance API's effective organization settings cover artifacts installed as apps. She reads them with `GET /v1/compliance/organizations/{organization_id}/settings`, which returns the enforced state after all policies are applied.

`artifact_install_as_app_enabled` tells whether members can install artifacts as apps in Claude Desktop. `artifact_app_permissions_enabled` tells whether those apps can ask members for permission to use desktop features, such as notifications and keyboard shortcuts. `artifact_app_full_access_enabled` tells whether they can ask members for full access to their computer.

For the timer, the first two flags are the relevant ones: installation and notifications. Full access is reported separately.